`tokenCheck` is the Express middleware in the Zoom plugin's Server-to-Server OAuth with Redis example (anthropics/knowledge-work-plugins). It runs when a request arrives at a protected route such as `GET /api/users` and first looks in Redis for a cached access token. When the token is missing, the middleware requests a new one from Zoom and caches it with a time to live (TTL) of `expires_in` minus 10 seconds, `expires_in` being a field of Zoom's token response.

```javascript
let token = await redis.get('access_token');

if (!token) {
  const { access_token, expires_in, error } = await getToken();
  // ...
  await setToken(redis, { access_token, expires_in });
  token = access_token;
}
```